**The `iteration_notes` field in asset-comps**

`iteration_notes` is a field of `progress.json`, the loop-control file used by the asset-comps skill in Anthropic's anthropics/life-sciences repository. It holds a running log of what each phase did and which choices were made. The skill's rule for it reads: "Add to `iteration_notes` at each write. Never drop or replace what's there."

```json
"iteration_notes": "[running log of what each phase did and the choices made]"
```